Claude Code monitoring, Agent SDK observability, and Cowork activity monitoring are three separate guides, one for each of those products. The Cowork guide deals with monitoring Cowork activity with OpenTelemetry. All three stand apart from the OpenTelemetry tracing guide for the Claude API and the Anthropic SDK, which deals with tracing Messages API requests, tool uses, and Managed Agents sessions.